Compensation band data for a role and level, a check on headcount approval, and automatically filled-in benefits details can all come from a company's HR information system (HRIS) when Claude drafts an offer, provided that system is connected. In Anthropic's `human-resources` plugin the connector is written as the placeholder `~~HRIS`, and these three instructions are the HRIS-connected behavior that the `/draft-offer` skill specifies.